A retailer's security engineer needs to see the risks in how staff use Claude, but the desktop team refuses to install another piece of monitoring software on thousands of machines.

Cloudflare's CASB (cloud access security broker) integration with the Claude Compliance API suits that constraint because it is agentless. It gives security teams visibility into posture, data and compliance risks across their organization's use of Claude. The Compliance API lets security platforms like Cloudflare monitor Claude activity inside tools a team already uses, and it is available to Claude Enterprise plans and Claude Platform customers.

For a Claude Enterprise organization, the engineer asks the Primary Owner to enable the API from Organization settings > API, has an access key created on the same page, and works through the Cloudflare setup guide. Claude Platform customers contact their Anthropic sales team.